Connecting a Google Cloud identity gives Claude Tag access, but Claude also needs to know the purpose of that access. A short statement does the job, for example: `Use the Cloud Storage JSON API at storage.googleapis.com to read the bucket example-reports. Google Cloud access is already set up.` An admin adapts the API, host, and resource to the organization's own setup and puts the line in the scope's custom instructions.